Five IDs and paths are scribbled on a sticky note for a ski-resort concierge bot, and the developer wants them in one file without guessing which value nests where. The bot uses Workload Identity Federation, trading its identity provider's JWT for a short-lived Anthropic token.

A federation profile, read by the Claude SDK and the `ant` CLI, holds them. Saved as `<config_dir>/configs/production.json`:

```json
{
  "version": "1.0",
  "authentication": {
    "type": "oidc_federation",
    "federation_rule_id": "fdrl_...",
    "service_account_id": "svac_...",
    "identity_token": {
      "source": "file",
      "path": "/var/run/secrets/anthropic.com/token"
    }
  },
  "organization_id": "00000000-0000-0000-0000-000000000000",
  "workspace_id": "wrkspc_...",
  "base_url": "https://api.anthropic.com"
}
```

Inside `authentication` go the type `oidc_federation`, the federation rule's ID, the service account's ID, and `identity_token`, which says where the JWT is found. The remaining fields stay at the top level: `version`, `organization_id`, `workspace_id`, and `base_url`. The file is non-secret and can be committed.